**Q: I'm new to IT admin work. I need to know who actually uses Claude, what we spend, and whether people's access is still correct. Can I manage that the way we manage our other software subscriptions?**

CloudEagle.ai is built for that. It integrates with the Claude Compliance API, which lets outside platforms monitor Claude activity, to give IT and security teams first-party visibility into who uses Claude and whether their access is current. It pairs the activity data with usage and spend analytics, and with automated provisioning and deprovisioning (granting and removing access). Claude is then governed alongside every other SaaS and AI tool. The Compliance API is available to Claude Enterprise plans and Claude Platform customers. On Claude Enterprise, Admins don't see the API settings page, so ask the Primary Owner to enable it before using the CloudEagle.ai setup guide.